**Who refreshes the federated token in an EKS pod?**

Python code on EKS does not have to implement the Workload Identity Federation exchange or its refresh; the Anthropic Python SDK does both. It needs the location of the Kubernetes-projected token, such as `/var/run/secrets/anthropic.com/token`, which the Pod spec exposes as `ANTHROPIC_IDENTITY_TOKEN_FILE`. Wrap that path in `IdentityTokenFile` and pass it as `identity_token_provider` to `WorkloadIdentityCredentials`:

```python
import os

import anthropic
from anthropic import IdentityTokenFile, WorkloadIdentityCredentials

token_file = IdentityTokenFile(os.environ["ANTHROPIC_IDENTITY_TOKEN_FILE"])
credentials = WorkloadIdentityCredentials(
    identity_token_provider=token_file,
    federation_rule_id=os.environ["ANTHROPIC_FEDERATION_RULE_ID"],
    organization_id=os.environ["ANTHROPIC_ORGANIZATION_ID"],
    service_account_id=os.environ["ANTHROPIC_SERVICE_ACCOUNT_ID"],
    workspace_id=os.environ.get("ANTHROPIC_WORKSPACE_ID"),
)
client = anthropic.Anthropic(credentials=credentials)
```